**Q: Whenever I search Slack I get either hundreds of hits or none at all. Does the Slack plugin's search skill suggest a way to work through that?**

It does. The slack-search skill, from the partner-built Slack plugin in anthropics/knowledge-work-plugins, recommends starting broad and then narrowing. The first query should be a simple keyword or a natural language question. What follows depends on the result count. With too many results, the skill says to add filters, meaning modifiers such as `in:` for a location, `from:` for a sender, or a date range. With too few, it says to remove filters and try synonyms or related terms. A crowded keyword search might be tightened like this:

```
budget in:channel-name after:2025-01-01
```